**Pre-flight checklist: four things to settle before a Claude model × effort walk spends money**

A cost walk tests cells (one Claude model at one effort level) against an eval, looking for the cheapest cell that clears a quality floor. The incumbent is the configuration currently holding first place. Settle these items in the written plan before the first probe runs.

1. **Noise bar measured.** The noise bar is how far scores move when nothing changes. Obtain it by repeating runs of the incumbent configuration, or by computing pass@k over results files you already have. The margin above the quality floor and the rule for promoting a cell to incumbent both need this number, so it has to exist before the walk begins.

2. **One effort level per costed session.** On the Messages API, top-level effort shapes the rendered prompt, and changing it mid-conversation can invalidate all or part of the prompt cache. If effort moves inside a session whose cost you are recording, invalidation noise ends up in the effort arm's cost figures.

3. **Billing basis named for every cell.** Find out how the eval harness's ledger prices cache reads and cache writes. The Claude API bills exact token counts from the cache breakpoints, and a harness may count differently, so one run can report materially different costs under two accountings. Do this check before anyone quotes an absolute cost.

4. **Quality probe declared or waived.** The walk is built to avoid the expensive corner, which means a migration that passes early leaves the ceiling unknown. To measure it, list a single quality-reference cell outside the cost walk: the top-right cell (top tier, high effort) or the above-grid frontier tier at low effort. Label it as a reference in the plan. On a tight budget it can be skipped.